Auto mode is a Claude Code permission mode in which a separate classifier model reviews Claude's actions instead of the user. The classifier blocks the actions that it judges unsafe. Not every prompt disappears, since Claude Code still asks the user about some actions. Explicit ask rules and deny rules that the user has set continue to apply, and an organization can turn auto mode off.